Knowing when to stop reading a Claude Managed Agents stream comes down to two exits and one exception. A terminated session is an exit, and so is an idle session, unless the idle state means the session is waiting on the client. In the TypeScript SDK's beta stream, the events are `session.status_terminated` and `session.status_idle`, and the stop reason that keeps the loop running is `requires_action`.

```typescript
for await (const event of stream) {
  if (event.type === "session.status_terminated") break;
  if (event.type === "session.status_idle" && event.stop_reason.type !== "requires_action") break;
}
```

Here `stream` is the awaited result of `client.beta.sessions.events.stream(session.id)`.